Testing a Model Context Protocol (MCP) server does not require writing a client first, provided the server communicates over standard input and output. The terminal can play the client's part: JSON messages pasted there arrive on the server's `stdin`, and the replies it writes to `stdout` show up right away. Launch the server with this command:

```
uv run server.py
```

The channel that makes this possible is MCP's stdio transport.